**Sorry if this is basic, but what is the "interception CA" on a self-hosted Agent Proxy actually for? Do my sessions need the whole PEM, key and all?**

They need only the certificate. The interception CA is a certificate authority that the proxy signs with: for each host that a session reaches, the proxy uses this CA to sign a certificate for that host. Sessions therefore have to trust the CA's certificate, and the private key is not what they trust. The proxy is the one that reads the full PEM file, with the CA certificate and its unencrypted RSA key, from the path in `SELF_HOSTED_AGENT_PROXY_CA_FILE`.